Each amendment entry in the Mode 1 summary of the amendment-history skill (commercial-legal plugin, Anthropic's claude-for-legal repository) has two elements. The Purpose line is one sentence on why the amendment existed, drawn from the recitals or clear from context; the skill says "If not stated, omit rather than guess." The Material changes list covers provisions changed, added or deleted, each with a section reference:

```markdown
- [Provision] (§[X.X]): [what it said before → what it says now,
  in plain English]
- [New provision added] (§[X.X]): [what it does]
- [Provision deleted] (§[X.X]): [what was removed and why it matters]
```